After Claude edits a file with `str_replace` in the Claude API's code execution sandbox, the result shows the change as a diff:

```json
{
  "type": "text_editor_code_execution_str_replace_result",
  "old_start": 3,
  "old_lines": 1,
  "new_start": 3,
  "new_lines": 1,
  "lines": ["-  \"debug\": true", "+  \"debug\": false"]
}
```

Creating a file instead reports `is_file_update` (whether the file already existed) in a `text_editor_code_execution_create_result`. Viewing one reports `file_type`, `content`, `num_lines`, `start_line`, and `total_lines` in a `text_editor_code_execution_view_result`. Whichever shape applies, it is the `content` of a `text_editor_code_execution_tool_result` block.